Questions on transfer pricing, R&D credits and nexus come back with primary-source citations in one corner of Anthropic's CFO organization, as Alice Fong described it in May 2026. The same group handles indirect-tax and cash reconciliations using the skill pattern that accounting relies on. Fong was describing the tax and treasury team and its use of Claude Cowork.